**How the Claude Managed Agents notebooks handle setup**

The Claude Managed Agents cookbooks are a set of Jupyter notebooks in the `managed_agents` directory of anthropics/claude-cookbooks, covering Anthropic's hosted runtime for stateful agents that use tools. Every one of these notebooks installs its own dependencies when it runs. Each also prompts for whatever credentials it needs. The getting-started instructions still ask you to set `ANTHROPIC_API_KEY` in your environment before opening the first notebook.